**Staying logged in when Office runs in a browser**

Noor, a freelance grant writer, works entirely in Word on the web. She keeps her Claude login details on a sticky note because the side panel forgets her so often, and she wants a setup that remembers her.

To keep the Claude for M365 sign-in in Office on the web, Noor needs four things together:

- a normal window, not a private one
- a browser other than Safari
- a browser profile that keeps site data
- site data allowed for embedded sites in that profile

The last item matters because browsers treat the add-in's storage as third-party in Office on the web. Safari is excluded because it keeps an embedded site's storage only until it quits. Even with this setup, a claude.ai account sign-in expires 27 to 30 days after signing in, so Noor will still log in periodically.